How can you tell whether Anthropic is able to fetch and parse your identity provider's JWKS (its public signing keys) from the URLs you typed, before any issuer, service account, or rule exists? A dry run answers that, exposing reachability problems and configuration mistakes at an early point in Workload Identity Federation setup for the Claude API. It is offered as an optional step of the Claude Console's Connect workload wizard, under the label **Verify issuer**.